**`evaluated_permission: "ask"` in Claude Managed Agents**

`evaluated_permission: "ask"` marks a tool call that is waiting for your approval in Claude Managed Agents (beta). A call gets this outcome under the `always_ask` permission policy, or under the `auto` policy when the server reaches no determination. It arrives as an `agent.tool_use`, `agent.mcp_tool_use`, or `agent.custom_tool_use` event. A `bash` call paused by `always_ask` appears on the event stream like this:

```json
{
  "type": "agent.tool_use",
  "id": "sevt_01def...",
  "name": "bash",
  "input": {
    "command": "pip install -r requirements.txt"
  },
  "evaluated_permission": "ask",
  "evaluation": {
    "type": "always_ask"
  },
  "processed_at": "2026-03-25T14:01:45Z"
}
```